**Why the allowlist doesn't explain git traffic**

Tomasz administers his company's Slack assistant and is mapping which rule covers which outbound call. He can account for the calls to the data warehouse and the issue tracker, but he can't match repository clones and pull request calls to any entry on his list of allowed domains.

Those calls take another route. In Claude Tag, Agent Proxy is the network boundary between a session's sandbox and everything else, and it checks destinations against three allow layers: a credential's allowed websites, allowed domain entries, and the environment's network access setting. In an Anthropic-hosted environment, a GitHub API request or a git operation doesn't go through those layers. It goes through a separate GitHub proxy instead.

Tomasz should therefore treat GitHub API and git traffic as its own path when he maps or troubleshoots a channel's access.